**Q: How does a Claude Code mod actually plug in? When does my code run?**

Claude Code emits an event each time it does something. Calling a tool is one example, and asking for permission or drawing part of the screen are others. A mod is a TypeScript function that hooks into one of these events. There are four positions it can take relative to the event: it can run before it, after it, or instead of it, or it can wrap the event, which means running code both before and after. For a tool call, that means a mod's code could run ahead of the call, follow it, take its place, or surround it on both sides.